A food truck's ordering tablet runs on a phone hotspot. Its developer wrote error handling only for `Anthropic.APIError` and was puzzled when a hotspot dropout slipped past that branch.

In the TypeScript SDK's beta streaming tool runner, a connection lost mid-stream does not arrive as an `Anthropic.APIError`. Tool-input JSON that the SDK cannot parse at all does not arrive as one either. These two failures get the same treatment: issue the turn again on a fresh runner built from `runner.params`, and give up after a few failures in a row. Genuine API errors go the opposite way and are rethrown.

```typescript
} catch (err) {
  if (err instanceof Anthropic.APIError || attempt >= 2) {
    throw err;
  }
  runner = client.beta.messages.toolRunner({ ...runner.params });
}
```

Here `attempt` counts consecutive failures. Errors that the code throws on purpose, such as one for a cut-off tool input, belong in the rethrow condition too.